Volunteers maintain a hiking association's trail-report summarizer, and each of them signs in to Claude differently. One of them has written a helper that checks several places for a secret and falls back on a key typed into the file.

The helper duplicates what the Claude API TypeScript SDK already does. Called with no arguments, the `Anthropic` constructor resolves credentials from the environment, using one of three sources:

- the `ANTHROPIC_API_KEY` environment variable
- the `ANTHROPIC_AUTH_TOKEN` environment variable
- a profile created by running `ant auth login`

```typescript
import Anthropic from "@anthropic-ai/sdk";

const client = new Anthropic();
```

A volunteer who exports either variable is covered, and so is one who has logged in with `ant auth login`. The fallback key comes out of the file, since an API key should not be hardcoded. Passing `apiKey` to the constructor is reserved for cases where a specific key must be injected.